Running permitted custom tool calls, holding pending ones and skipping denied ones is logic that a Claude Managed Agents (beta) application can delegate to its SDK. Version matters here, because older releases can run denied calls. The minimums are 2.17.0 for Go, 2.16.0 for Python and 1.16.0 for TypeScript. Confirming a call whose `evaluated_permission` is `ask` cannot be delegated and stays in your code. The SDK components that handle the rest are the tool runners.